Two sister companies compare notes on a shared warehouse-training chatbot. Both use Claude in Microsoft Foundry, yet the quicker-writing model that one team recommends is not an option listed for the other. One company's Foundry is hosted on Azure and the other's is hosted on Anthropic.

The option in question is fast mode, which gives up to 2.5x higher output tokens per second at premium pricing. Microsoft Foundry offers it through the Messages API, and the hosting decides the models. Microsoft Foundry (hosted on Azure) has fast mode for Claude Opus 5.5. Microsoft Foundry (hosted on Anthropic) has it for Claude Fable 5.2 and Claude Mythos 5.2.

Each team picks from its own list, then follows the same steps. Fast mode models on Foundry have IDs ending in `-fast`, so the chatbot sends requests to a deployment of that model and omits `speed`.